**Q: Writing a `credentialHelper` script for our plugin marketplace. What proxy environment does it start with?**

Claude Desktop on 3P gives the script `HTTPS_PROXY` and `HTTP_PROXY` resolved for the marketplace's host, unless the environment that starts Claude Desktop already sets proxy variables. What the script sees depends on how that host resolves:

- **A proxy is set:** both variables carry it, and `NO_PROXY` lists `localhost`, `127.0.0.1` and `::1`.
- **The connection is direct:** `HTTPS_PROXY` and `HTTP_PROXY` are empty.
- **All of the host's proxies are SOCKS proxies, or Claude Desktop can't resolve a proxy:** the script gets no proxy variables.

An empty value and a missing variable are therefore different cases that your script can meet.